Whenever an HVAC service franchise opens a branch, a setup script should prepare that branch's dispatch agent: somewhere to run, somewhere for credentials, somewhere for remembered notes. The script first checks what exists, adds whatever is missing, and corrects settings on items already there.

On Claude Platform on AWS these resources are environments, vaults and memory stores, and their AWS IAM actions follow one pattern. `GET` on the collection needs a List action, `POST` on the collection needs a Create action, and `POST` on one item needs an Update action:

```text
GET  /v1/environments        ListEnvironments
POST /v1/environments        CreateEnvironment
POST /v1/environments/{id}   UpdateEnvironment
GET  /v1/vaults              ListVaults
POST /v1/vaults              CreateVault
POST /v1/vaults/{id}         UpdateVault
GET  /v1/memory_stores       ListMemoryStores
POST /v1/memory_stores       CreateMemoryStore
POST /v1/memory_stores/{id}  UpdateMemoryStore
```

The script's role allows these nine, each prefixed `aws-external-anthropic:`.